On his first day at a new job, Kwame inherits a codebase he has never seen. He would like his coding assistant to have project notes, but he doesn't yet know enough to write them.

Claude Code's `/init` command generates a starter CLAUDE.md, the configuration file that gives Claude project-specific context. Kwame moves into the project, starts Claude Code, and types the command in the session:

```
cd your-project
claude
/init
```

As Anthropic's November 2025 guide describes it, Claude then examines the codebase by reading package files, existing documentation, configuration files and code structure, and produces a CLAUDE.md tailored to the project. The generated file typically includes build commands, test instructions, key directories and the coding conventions Claude detected. The command can be run in any Claude Code session, and its output still needs review.